**Q: I'm reading Cowork events in the Compliance API. I figured `claude_project_id` on a session update was the project the session came from, but some records don't have it at all. What am I missing?**

It is the destination, not the origin. The `cowork_session_updated` activity in `GET /v1/compliance/activities` records that a Cowork session was updated. `cowork_session_id` is the tagged ID of that session, for example "sess_01HX...". `claude_project_id` is the tagged ID of the project the session was moved to, if any, for example "claude_proj_01HX...".

The project field is optional and nullable, and it is absent when the session was removed from its project. Use `cowork_session_id` to identify the session in either case.